A reviewer checking a build that uses Claude through a cloud platform should compare two version numbers. One belongs to the base Anthropic Java SDK, `anthropic-java`. The other belongs to the platform artifact, which may be `anthropic-java-vertex`, `anthropic-java-aws`, `anthropic-java-bedrock`, `anthropic-java-foundry` or `anthropic-java-google-cloud` (beta). These numbers have to be equal, so a base dependency at `3.24.0` means the platform artifact is declared at `3.24.0` too.